A growing tool collection raises two questions for a request that uses Claude's beta MCP connector in the Messages API. How does the right Model Context Protocol (MCP) tool get picked? Supported models such as `claude-opus-5-6` select from each tool's name and description, which makes precise descriptions worth writing. How can the set be narrowed? Once several servers contribute dozens of tools, surfacing just those relevant to the current query is an option, achieved by pairing the Tool search tool with `"default_config": {"defer_loading": true}` on an `mcp_toolset`.